**Getting every page of a usage or cost report**

A large query to Anthropic's Usage & Cost Admin API can come back in several pages, so one request may not hold the whole date range. To collect the rest from `usage_report/messages` or `cost_report`, repeat the request with the `page` parameter set to the `next_page` value of the previous response, for as long as `has_more` is true. Quit once `has_more` turns false or no `next_page` value arrives. In the Claude Cookbook's CSV exports, the loop also gives up after 20 pages (`max_pages = 20`). This Python helper builds the next query from a parsed JSON response:

```python
def next_params(params, response):
    if not response.get("has_more", False):
        return None
    next_page = response.get("next_page")
    if not next_page:
        return None
    current_params = params.copy()
    current_params["page"] = next_page
    return current_params
```